**`toolTimeoutSec` in `managedMcpServers` (Claude Desktop, third-party deployments)**

`toolTimeoutSec` sets how many seconds a tool call to one managed MCP server may run. It accepts values from 5 to 3,600 and applies in place of `mcpToolTimeoutSec` for that server. Claude Desktop v4.29.0, dated 2026-10-27, added the key for third-party deployments, on both local and remote `managedMcpServers` entries.